**Q: Am I right that the rebalance review skips the save-permission question when it has nothing to save?**

Yes. The portfolio-rebalance-review skill in Anthropic's Claude for Financial Advisors plugin states the rule this way: "A run that saves nothing asks nothing." It names four such runs. One analyses a portfolio already saved in the advisor's library on the analytics platform. One finds that the platform isn't connected. One has no holdings to build a portfolio from. The last is a run whose security search failed, meaning the platform's lookup that resolves positions was refused or returned an error. In all four cases the skill tells Claude not to ask for permission to save.